# Worked example: rolling out Claude Code auto mode to a mixed team

A platform lead supports developers who reach Claude Code through Amazon Bedrock and others who use the Anthropic API. She wants fewer interruptions during long tasks and works through three questions.

**Does auto mode remove the interruptions?** It removes routine permission prompts. Claude Code routes tool calls through a classifier, and the classifier blocks whatever it considers irreversible, destructive, or directed outside the environment.

**Can both groups use it?** Yes. Auto mode is open to all users regardless of provider. Besides Amazon Bedrock and the Anthropic API, the list includes Claude Platform on AWS, Google Cloud's Agent Platform, Microsoft Foundry, and signed-in Claude apps gateway sessions. When one developer sees it reported as unavailable, the lead goes to the full requirements, which also cover the supported models and, for Team and Enterprise plans, an organization-level control.

**What happens when developers add their own rules?** The lead puts a `soft_deny` entry in the `autoMode` block of managed settings. A developer then adds an `allow` entry for the same action in `~/.claude/settings.json`. Claude Code combines the entries from both scopes, with these results:

- The managed entry remains, because developers can't remove entries that managed settings provide.
- The personal entry is accepted, because developers can extend `environment`, `allow`, `soft_deny`, and `hard_deny`.
- The `allow` entry can override the `soft_deny` entry, because allow rules work as exceptions to soft block rules in the classifier.

Since this combination is additive and not a hard policy boundary, she moves the restriction to `permissions.deny` in managed settings, which blocks matching calls before the classifier runs.